**Getting a 400 when I message a session that ran out of budget. Also, where did the message I sent seconds earlier go?**

Both are expected in Claude Managed Agents with async tools (beta). Once the session stops at its budget, your next message on the primary thread is answered with a 400 error. New calls that the thread's scripts try to make fail as well, and those failures produce no event, so you won't see them in the stream.

The earlier message, if the API accepted it just before the cap, is waiting. It stays that way at least until you raise the budget or remove it.